Catch blocks that fail silently, error handling that is inadequate, fallback behavior that is inappropriate and error logging that is missing are the problems worth hunting for after writing error handling, while reviewing try/catch blocks, or before a pull request with error handling is finalized. In the PR Review Toolkit plugin from Anthropic's `claude-plugins-official` repository, one agent searches for these four problems and flags how severe each issue is. It is called `silent-failure-hunter`.